Owen, a game tools programmer, has a Claude Code conversation running at his desk and would like to pick up that same conversation on another device while he waits in a meeting room. When he tries, Claude Code refuses.

Remote Control is the Claude Code feature that syncs a conversation across devices. To do so, it stores the session transcript on Anthropic servers. Owen's studio has Zero Data Retention (ZDR) enabled for Claude Code on Claude for Enterprise, and under ZDR Anthropic does not store prompts and responses after returning them, except where law or misuse prevention requires it. Because it depends on a stored transcript, Remote Control is one of the features that ZDR disables automatically. The restriction is enforced in the backend, so it applies to Owen even if his client still displays the feature.